A running-coach app spans iPhone and Apple Watch, and its developer wants Claude to answer training questions on both through Apple's Foundation Models framework. His toolchain and deployment targets predate version 27, and he wonders whether they will do.

They will not work with Claude for Foundation Models, the beta Swift package that provides Claude to that framework. Building needs Xcode 27 (beta). Running needs iOS 27, macOS 27, visionOS 27 or watchOS 27, each of them in beta. The reason is that these are the releases in which Foundation Models supports server-side language models, the role Claude fills. He should install Xcode 27 and use iOS 27 for the phone and watchOS 27 for the watch wherever the Claude feature runs.